Claude in Microsoft Foundry offers legacy zero data retention (Legacy ZDR), though not to every customer and not automatically. The customer must be eligible, the customer must ask for it, and Anthropic must approve the request. Anthropic is the data processor on Claude in Microsoft Foundry. Where Legacy ZDR is in place, Anthropic does not store prompts or responses at rest after returning the API response, except where needed to comply with law or combat misuse.